**Remote Microsoft 365 connector: data path**

The remote Microsoft 365 connector is the Anthropic-hosted option for Claude Desktop on third-party inference. Claude Desktop calls a connector service in Anthropic's infrastructure, and that service calls Microsoft 365. Data in transit therefore passes through Anthropic's infrastructure, which is based in the United States. Anthropic does not collect or store any data that transits the server. Whatever Claude reads through the connector still becomes part of the conversation, and the conversation goes to the organization's inference provider.